`kubectl exec` is one way to run `spire-agent api fetch jwt` from the right place when a SPIRE registration entry describes a Kubernetes workload. The pod must satisfy the entry's selectors and have the SPIRE Agent socket mounted. For entries on VMs or bare-metal hosts, the command instead has to run as the user or process matching the entry's `unix:` selectors. These conditions apply when fetching a JWT-SVID, the workload's signed token, to verify federation with the Claude API, because the Workload API attests the caller.